Reading a tiered physics plan from a new hire, a department head notices a disclaimer at the bottom that other teachers' plans lack, and she asks where it came from. The explanation lies in how the `k12-lesson-differentiation` skill of Claude for Teachers grounds science lessons in standards.

Its science reference points Claude to Step 2, "Ground in standards", in SKILL.md, which has two paths. If the Learning Commons Knowledge Graph is connected, Claude uses the Science section of `references/learning-commons-kg.md`. That connector provides access to academic standards across all 50 states and the progressions beneath them. When the teacher's state is known from Step 0, Claude is told to pass the relevant jurisdiction in the Knowledge Graph call.

If the Knowledge Graph is not connected, Claude is to proceed from best knowledge and add the disclaimer footer to the teacher plan.